**Deadline in a Claude Enterprise domain claim**

A Claude Enterprise domain claim, in which an admin starts closing the personal Claude accounts on the company's email domain, comes with a notice and a deadline. Each affected user receives an email and an in-product notification saying that the account has been claimed. The notice gives the deadline for choosing what happens to the account's data. That deadline falls at least 30 days after the date the admin initiates the claim.